# Decision guide: which thinking blocks can a Claude API client omit?

With preserved thinking on the Claude API, a replayed `thinking` block is verified against the conversation before it and the previous thinking block. Answer these questions in order before omitting any block. The examples label a history's thinking blocks A to F, oldest first.

**1. Is an assistant turn's `tool_use` still waiting for its `tool_result`?** That turn should keep its thinking.

**2. Where does the cut fall?** Three patterns are permitted, and each leaves an unbroken run of the original sequence.

| Cut | Blocks sent | Outcome |
|---|---|---|
| From the start, oldest first | C D E F | Allowed |
| From the end | A B C D | Allowed |
| Everything | none | Allowed |
| From the middle | A B D E F | D, E and F are invalidated |

An allowed cut costs the reasoning held in the omitted blocks, while the blocks that are kept remain valid. A gap in the middle invalidates every block after it.

**3. Does the cut split neighbours?** Suppose C and D sit in one turn with no other block between them. They are checked together, so both are sent or both are omitted, and a cut that ends at C is wrong. `prefix_diff.py`, the diff script of the preserved-thinking migration workflow, doesn't test this, so the rule needs its own review.

**4. Might the block be wanted again?** Treat removal as one-way. If A and B are left out and the conversation then produces G and H, reinserting A and B invalidates G and H, because those two were produced while A and B were gone.